After switching a support tool from Claude Opus 4.8 to Claude Opus 5, a backend engineer saw some requests come back with a 400 error. The failing ones ran at a very high effort setting and carried a line from the old code:

```
thinking: {"type": "disabled"}
```

On Claude Opus 5, thinking is on by default, and it can be turned off only at effort levels up to `high`. At effort `xhigh` or `max`, sending that line fails with a 400 error. Anthropic's changelog warns that this breaks code written for Opus 4.8.

The engineer has two fixes. To keep `xhigh` or `max`, remove the line and leave thinking on. To keep thinking off, lower the effort to `high`, `medium` or `low`, where disabling it is allowed.